**Claude Code managed settings: which local surfaces read them**

Managed settings are the Claude Code settings that an organization deploys to its developers and that rank above user, project, and local values, apart from a few security-sensitive exceptions. On a developer's machine, every managed source (server-managed settings, MDM or OS-level policy, the managed settings file, and the Windows HKCU registry value) is read by the terminal, the VS Code extension, the JetBrains extension, the desktop app's Code tab, and Agent SDK sessions. For the Agent SDK, this holds even when `settingSources` leaves out the user, project, and local files.